**I like how Claude Code's own system prompt works and only want to add a couple of house rules. Do I have to copy it into my Python Agent SDK project and edit it?**

You don't. The Python Agent SDK has a `SystemPromptPreset` form that selects Claude Code's preset system prompt for you. It's a typed dict with two required fields: `type` must be `"preset"`, and `preset` must be `"claude_code"`. Your rules go in the optional `append` string, which adds instructions to the end of the preset prompt.

```python
from claude_agent_sdk import ClaudeAgentOptions

options = ClaudeAgentOptions(
    system_prompt={
        "type": "preset",
        "preset": "claude_code",
        "append": "Write a docstring for every new function.",
    },
)
```

Leave `append` out if you want the preset with no additions.